Order matters when cleaning up a partial Claude answer for a retry: discard tool calls lacking a result first, and trim trailing whitespace afterward. With the Python SDK, starting from the refused `response`:

```python
blocks = [b for b in response.content if b.type != "tool_use"]
if blocks and blocks[-1].type == "text":
    blocks[-1] = blocks[-1].model_copy(update={"text": blocks[-1].text.rstrip()})
messages = [*messages, {"role": "assistant", "content": blocks}]
```

The appended assistant turn is the continuation message for fallback credit, a Messages API beta (`fallback-credit-2026-07-01`). Add it only if the refusal's `fallback_has_prefill_claim` is `true`.